**Our support bot's chats run very long. Is there something on the Claude API that shortens the old history while the last few exchanges stay untouched?**

Yes, use keep-tail compaction, also called compaction that keeps recent turns. It builds on on-demand compaction, where you ask the API to summarize messages you send. The older part of the chat is condensed into a summary block, and the most recent turns follow that block word for word, so Claude reads the customer's latest messages in their original form.

The feature is in beta on select models, and requests need the beta header `compact-2026-09-04`. In the Python SDK you pass it as `betas=["compact-2026-09-04"]` to `client.beta.messages.create`. Your code decides where the old history ends and the kept tail begins.